**When search filters don't work the way one would guess**

A regional economic development officer wants a sorted list of private manufacturers in her state. She is unsure how such a search should be set up. Should the state be abbreviated? Is "manufacturing" a category or just a search word? How is the order chosen?

The PrivCo Data plugin in the Claude marketplace anticipates these questions through its privco-mcp-search skill. The skill covers the non-obvious filter semantics of the PrivCo MCP tools, meaning the rules for what each filter expects. Among the points it covers are three that match her doubts:

- the use of the full state name
- the difference between industry and keyword
- the sorting enum, the fixed set of values allowed for sorting

Because these rules are not obvious, the plugin teaches them to Claude through the skill so that it can use the PrivCo tools correctly.